A computer science student, Yuki, uses Brave on a Mac. Her Claude Code session can't reach the browser after she reconnected the extension and restarted everything, and the file locations a classmate sent her cover only Chrome and Edge.

Claude Code's Chrome integration also works with other Chromium-based browsers such as Brave, Arc, Vivaldi, and Opera. They read the same native messaging host configuration file that Claude Code installs, `com.anthropic.claude_code_browser_extension.json`, but each reads it from its own configuration directory, which is named after the browser. For Brave on macOS, Yuki checks this folder:

```text
~/Library/Application Support/BraveSoftware/Brave-Browser/NativeMessagingHosts/
```

On Windows, every browser has a separate registry key. Brave's is:

```text
HKCU\Software\BraveSoftware\Brave-Browser\NativeMessagingHosts\
```

She verifies that the file is present in Brave's folder, not in Chrome's.